`<technique>-aggregate-document` is the root of the Allotrope Simple Model (ASM) hierarchy as laid out in the Field Classification Guide, part of the instrument-data-to-allotrope skill in Anthropic's bio-research plugin. It has three kinds of child. A `device-system-document` holds information about the instrument hardware, a `data-system-document` holds software and conversion information, and an array written `<technique>-document[]` holds the data for each run or sequence.